You can confirm that an environment variable has displaced your saved login without guessing. If `ANTHROPIC_API_KEY` or `ANTHROPIC_AUTH_TOKEN` is exported and overrides a profile created by `ant auth login`, the Anthropic CLI (`ant`) says so in a note on stderr. A second check is available at any time and shows which credential source came out on top for Claude API calls: `ant auth status`.